Enable first, then create the key: that order matters when an organization admin wants access to the Compliance API's Activity Feed (its log of organization activity) from Claude Console. The key type for this is the Console Admin API key, which the organization admin creates in Claude Console. If the Compliance API isn't enabled for the organization at the moment of creation, the new key does not get the `read:compliance_activities` scope.